**Custom networking and hand-written serializers**

Viktor runs a busy content-tagging service in Python. He builds his own HTTP client for the SDK, and he wrote a function that copies response fields into a dictionary for storage. He suspects that both could be simpler.

Version 0.24.0 of the Anthropic Python SDK (2024-04-09) addressed both areas. It added `DefaultHttpxClient` and `DefaultAsyncHttpxClient`, and it added the `to_dict` and `to_json` helper methods on the SDK's data models. His field-copying function can give way to the helpers:

```python
record = message.to_dict()
text = message.to_json()
```

Before he tunes connection limits by hand, he should know an earlier change. Version 0.22.0 (2024-04-04) raised the default HTTP `max_connections` to 1000 and `max_keepalive_connections` to 100.